A junior mechanical engineer has finished scoring three gearbox options and asks what she should actually hand to the review board. The scoring table alone does not say what to choose or why.

In Claude for Manufacturing, the trade-study-report skill produces a decision memo for this purpose. It is the document that gets read in the review and defended afterward, and it carries five sections:

- **Recommendation**: the option, stated plainly, in the first line.
- **Reasoning**: why, grounded in the scored comparison.
- **Sensitivity finding**: whether the result is stable, or fragile and at what weighting it flips.
- **Ruled-out options**: each one with its specific cause.
- **Residual risks**: what the recommended option still carries, even after winning.

With these, her board can read the choice, the evidence for it, the reasons the other gearboxes lost and the questions that remain open.